**How to Prepare a Claude Messages API Integration for Context Editing**

Context editing selectively clears content from a conversation's history as it grows. Its server-side strategies are tool result clearing (`clear_tool_uses_20250919`) and thinking block clearing (`clear_thinking_20251015`), both applied before the prompt reaches Claude.

**1. Confirm your platform.** The feature is offered in beta through the Messages API on:

- Claude API
- Amazon Bedrock
- Amazon Bedrock (bedrock-runtime)
- Claude Platform on AWS
- Claude Models on Google Cloud (Anthropic managed)
- Claude Models on Google Cloud (Google managed)
- Microsoft Foundry

**2. Send the beta header.** Context editing has beta status on every model, so choosing a different model does not remove the requirement. The header value is:

```text
context-management-2025-06-27
```

Beta headers give access to experimental features and new model capabilities before they join the standard API.

**3. Use the right endpoint.** Context editing applies to `/v1/messages` requests that include `context_management`.

**4. Account for prompt caching.** Prompt caching lowers cost and latency by caching prompt prefixes. Context editing interacts with that cache, so an application using both should evaluate them together.

**5. Note the data handling status.** Context editing is eligible for zero data retention, with restrictions for Covered Models. Tool use clearing and thinking clearing edits are applied in real time.